The public library's backend already applies its cataloging rules, because a developer uploaded them through the Claude API last month. When a librarian opens claude.ai to tidy a few records by hand, the rules are missing.

The package is a custom Agent Skill, a bundle of instructions and optional resources that Claude loads when relevant. Custom Skills do not sync across surfaces. One uploaded through the Skills API (`/v1/skills` endpoints) is not available on claude.ai, and one uploaded to claude.ai needs its own upload to the API. Claude Code is separate from both, since its Skills are directories on the filesystem.

The library therefore manages a copy per surface. For claude.ai, that means uploading a zip file, which is available on Pro, Max, Ultra, Team, and Enterprise plans with code execution enabled. For Claude Code, the directory goes in `~/.claude/skills/` or `.claude/skills/`.